**Having Claude act as an expert at the task**

A prompt can encourage Claude to take on the characteristics of an expert by assigning it a role suited to the task. In an example that Anthropic published on May 20, 2024, the template opens with the words "You will be acting as a content moderator", and the job it describes is classifying chat transcripts as approved or rejected under a provided content moderation policy. Anthropic calls this best practice role setting, and templates produced by the prompt generator in the Anthropic Console make use of it.